**Building each async tools model list up from a core of six**

Async tools on the Messages API let an application report a slow custom tool call as running and send its outcome afterwards. Six models support them on every platform that offers the feature: Claude Haiku 5.5, Claude Sonnet 5, Claude Sonnet 5.5, Claude Opus 4.8, Claude Opus 5 and Claude Opus 5.5. Each of the shorter platform lists is this core plus a few additions.

1. **Microsoft Foundry (hosted on Azure), 7 models.** Add Claude Sonnet 5.6. No platform lists fewer models.
2. **Amazon Bedrock, 10 models.** Add Claude Fable 5, Claude Fable 5.1, Claude Mythos 5 and Claude Mythos 5.1.
3. **Claude Platform on AWS, 11 models.** Add Claude Fable 5, 5.1 and 5.2, Claude Opus 5.6 and Claude Sonnet 5.6.
4. **Amazon Bedrock (bedrock-runtime), 13 models.** Add Claude Fable 5, 5.1 and 5.2, Claude Mythos 5.1 and 5.2, Claude Opus 5.6 and Claude Sonnet 5.6. All 13 are reachable for async tools through InvokeModel only, never Converse, and none in AWS GovCloud.

Claude Fable 5 and Claude Fable 5.1 recur in all three AWS additions. They are also listed on the Claude API, both Claude Models on Google Cloud offerings and Microsoft Foundry (hosted on Anthropic), which leaves Azure-hosted Foundry as their single gap.

A product that ships on all three AWS offerings can choose from eight models, the core six plus those two Fable versions. If it must also run on Microsoft Foundry (hosted on Azure), the choice narrows to the core six, because Claude Sonnet 5.6 is absent from Amazon Bedrock and the Fable models are absent from Azure.